Calling a remote weather API from a tool in the Claude API's C# SDK involves reading the location argument, passing cancellation along, and handling HTTP failures. The argument comes from `toolUse.Input["location"].GetString()!`, and the token goes straight into the outbound call. On `HttpRequestException`, log what happened, then throw `BetaToolError` so the beta tool runner shows Claude your text. All of this lives in the `Run` delegate of a `BetaRunnableTool`. Here `CallExternalWeatherService` is application code.

```csharp
Run = async (toolUse, cancellationToken) =>
{
    var location = toolUse.Input["location"].GetString()!;
    try
    {
        return await CallExternalWeatherService(location, cancellationToken);
    }
    catch (HttpRequestException ex)
    {
        Console.WriteLine(ex);
        throw new BetaToolError($"Weather service unavailable: {ex.Message}");
    }
},
```